Tier 7 in the custom-connector skill of Anthropic's Claude for Manufacturing plugin is the numbered connector category whose failure is an export that stops landing. It stops silently, and no error shows up anywhere. The skill's failure table ties this directly to another skill in the same plugin, saying that it is exactly why the freshness check in `data-consolidate` exists.